**Matching an MCP caching hint to who should see the data**

Before returning a cacheable result, a server implementor has a question to answer: who is meant to see this primitive, meaning this tool, prompt or resource? The Model Context Protocol (MCP), specification version 2026-07-28, asks implementors to see that the caching hint agrees with the answer. A mismatch matters because results labeled `"public"` may be shared between callers, even from authenticated endpoints, while `"private"` results stay within one authorization context. The hint that should mirror the intended visibility is the `cacheScope` field.